**How do we avoid getting stuck on a newer self-hosted Claude Managed Agents release because of dynamic workflows?**

Turn dynamic workflows off before any workflow run takes place. A workflow run is the background execution of a script that an agent wrote to start many agents; the feature is in beta and on by default.

The first run is the point of no easy return, and a failed run counts too. After it, releases that predate dynamic workflows can't start on your database. The remaining way back to one of those releases is to restore a backup taken before that run, and every change made after the backup is lost. Act early, since an agent of multiagent type `multiagent_20261001` can start a run unprompted unless its definition turns workflows off.